An operations engineer named Tomás hosts an MCP server whose clients ask every so often whether any new build has finished. The builds are recorded in an upstream system that can list changes from a given position. He has started designing a table to remember where each client left off.

Poll mode in the MCP Events Extension (SEP-3415, created 2026-10-05, status Final) fits this request/response pattern. According to its non-normative SDK guidance, the server author writes a check function that looks for changes since a cursor, an opaque position marker that lets a client resume. When an `events/poll` request comes in, the SDK calls that check function for the request and returns its result.

The guidance describes the server as stateless in this mode. Tomás can drop the table and write the check function, which takes the cursor as an argument and returns any events along with a new cursor.